**Decision guide: does Shopping by Supraise fit the task?**

Shopping by Supraise is a plugin offered in the Claude marketplace. These questions match common needs against what its listing states.

**Is the aim to compare prices among large retailers?** The plugin lets Claude shop Amazon, Walmart, Target, Best Buy and other major US retailers in one place, for comparing prices and finding gifts. Payment is taken on Supraise.

**Which market and currency are involved?** The listing gives the scope as "US retailers, prices in USD." A shopper should expect US sellers and amounts in US dollars.

**Is the purchase a gift?** Gifts can be arranged as a single event or on a repeating basis. Three kinds of recipient are possible: the user, a person the user knows, or a stranger.

**Should a gift plan start as soon as Claude creates it?** It will not. Any gift plan set up in Claude is held in a paused state, and it stays that way until the user switches it on at supraise.com. Gift plans also need a Supraise account.

**Which tools does Claude receive?** There are 12: `create_cart`, `create_checkout`, `create_surprise_plan`, `get_account`, `get_cart`, `get_checkout`, `get_product`, `lookup_catalog`, `search_catalog`, `search_orders`, `update_cart` and `update_checkout`.